**Q: In the Zoom plugin's reconnecting WebSocket example, I assume the `error` handler is what kicks off the retry?**

It isn't. In the `ReconnectingWebSocket` class from the Zoom plugin's WebSocket guide (Anthropic's knowledge-work-plugins repository), the `error` handler only logs. A reconnect is scheduled on the `close` event, or in the `catch` block when the connection attempt throws. Each `connect()` call also fetches a fresh access token first, and a successful `open` resets the attempt counter to 0.

```javascript
this.ws.on('open', () => {
  console.log('Connected successfully');
  this.reconnectAttempts = 0; // Reset on successful connection
});

this.ws.on('close', (code, reason) => {
  console.log(`Disconnected: ${code} - ${reason}`);
  this.scheduleReconnect();
});

this.ws.on('error', (error) => {
  console.error('WebSocket error:', error.message);
});
```

`scheduleReconnect()` waits out a backoff delay and then calls `connect()` again.